An engineer at a recruiting agency has installed the Zoom plugin for Claude, from Anthropic's anthropics/knowledge-work-plugins repository. He needs to show live interview calls, held as real Zoom meetings, inside a styled web page, and he can't tell which of the plugin's instruction files applies.

The plugin's "Custom Meeting UI (Web)" guide settles the routing. The primary skill is the Meeting SDK web Component View skill, at `meeting-sdk/web/component-view/SKILL.md`. Component View is the Meeting SDK option that renders a meeting inside a page's own layout. For supporting guidance on authentication, the guide points to the OAuth skill at `oauth/SKILL.md`.

It also gives a warning: this use case should not go to the Video SDK unless the user is building a non-meeting custom session product. Since the interviews are actual Zoom meetings, that exception does not apply to him.